**Environments in the Anthropic Python SDK: which methods exist, and can I delete one or only archive it?**

Both are available. The resource is `client.beta.environments`, in the beta namespace. These four methods return a `BetaEnvironment`:

- `create(**params)` sends POST /v1/environments.
- `retrieve(environment_id)` sends GET /v1/environments/{environment_id}.
- `update(environment_id, **params)` sends POST /v1/environments/{environment_id}.
- `archive(environment_id)` sends POST /v1/environments/{environment_id}/archive.

`delete(environment_id)` sends DELETE /v1/environments/{environment_id} and returns `BetaEnvironmentDeleteResponse`. `list(**params)` sends GET /v1/environments and returns `SyncPageCursor[BetaEnvironment]`, a cursor-paginated page.

```python
archived = client.beta.environments.archive(environment_id)
deleted = client.beta.environments.delete(environment_id)
```

These two lines show the alternatives for an environment's ID, called on your SDK `client`.